**`"error"` and `"drop_block"`: the values of `prefix_mismatch_behavior`**

`"error"` is the default `prefix_mismatch_behavior` on Claude Fable 5.2: a thinking block sent back after earlier history changed causes a 400 error. `"drop_block"`, set with the `thinking-binding-controls-2026-08-01` beta header, discards the affected blocks and continues without that reasoning.

```text
prefix_mismatch_behavior: "drop_block"
```

Dropping blocks can raise output tokens, which makes the second value a stopgap for the period in which the history edits are being fixed. Either choice calls for monitoring, of 400 errors in the first case and of `input_transformations` entries in the second.